**Q: After my Claude Managed Agents agent edits a memory file, do I need to call some save or commit endpoint before the session ends?**

No. With a memory store (beta) mounted `read_write`, anything the agent writes under the store's mount path is persisted back to the store. The write also produces a memory version, an immutable record of the change, attributed to the session that made it. Other sessions sharing the store stay in sync.

Self-hosted sandboxes differ in timing. There the store's directory is a local copy rather than a live mount, and your environment worker syncs it with the store, so an edit becomes visible in the store and to other sessions only at a sync. On Amazon Bedrock there is no mounted directory; the agent uses memory tools that the service runs.